**Q: Both ZDR eligibility list calls can 404, so I handle them with a single retry block. Any reason not to?**

Yes, because the causes differ on these beta Claude API requests for Anthropic's zero data retention (ZDR) eligibility list.

A 404 when listing versions means you should check that your company accepted the Platform Zero Data Retention terms and that the credential belongs to the organization serving your end customers (your platform's customers). Access can take a few minutes. Ask your account team if the error persists or if `data` is empty. If your end customers apply to Anthropic directly, you don't get the list, and this 404 is expected.

A 404 on download calls for finding the newest version again and using its ID.